Before wiring up thousands of prompts, a Python developer at an amateur astronomy magazine wants the smallest script that hands Claude work to finish later, with no waiting on replies.

The Message Batches API covers this, processing Messages requests asynchronously. In the Python SDK, two types build the input. `MessageCreateParamsNonStreaming` holds the ordinary message parameters, and `Request` pairs them with a unique `custom_id`. The list then goes to `client.messages.batches.create`:

```python
import anthropic
from anthropic.types.message_create_params import MessageCreateParamsNonStreaming
from anthropic.types.messages.batch_create_params import Request

client = anthropic.Anthropic()

message_batch = client.messages.batches.create(
    requests=[
        Request(
            custom_id="my-second-request",
            params=MessageCreateParamsNonStreaming(
                model="claude-opus-5-6",
                max_tokens=1024,
                messages=[{"role": "user", "content": "Hi again, friend"}],
            ),
        ),
    ]
)

print(message_batch)
```

Scaling up means adding more `Request` entries, each with a different `custom_id`. The two imports come from different modules: `anthropic.types.message_create_params` and `anthropic.types.messages.batch_create_params`.